**Using `claude mcp add-json`. I need a stable OAuth callback port but have no client ID. Possible?**

Yes. Put `callbackPort` in the `oauth` object by itself and leave out `clientId`. Claude Code then uses the port you chose for the OAuth callback, where it would otherwise pick a random available one, and still registers the client with the MCP server automatically:

```bash
claude mcp add-json my-server \
  '{"type":"http","url":"https://mcp.example.com/mcp","oauth":{"callbackPort":8080}}'
```

Here the callback port is fixed at 8080, which matches a pre-registered redirect URI of `http://localhost:8080/callback`. It is the JSON counterpart of running `claude mcp add` with `--callback-port` alone on an HTTP or SSE server.